**Predefined values only** and **Any value** are the claude.ai labels for one field on a Claude Enterprise project tag key (beta), the category that reports group by. **Predefined values only** matches `allow_any_value: false`, and projects can then take only the values on the tag key's list. **Any value** matches `allow_any_value: true`, which lets a project take any valid value, with archived values as the exception.